A reference atlas that doesn't match the tissue of the query data is given as the reason scANVI can assign incorrect cell types during reference mapping, the process of carrying annotations from a labeled dataset over to an unlabeled one. Switching to a reference suited to the tissue is the remedy. That cause and fix are paired under the issue "Wrong predictions" in the label transfer reference of the scvi-tools skill, part of Anthropic's bio-research plugin.